A Claude API request that includes web search, code execution or another server-side tool can come back before the turn is complete. The cause is the server-side sampling loop: the API iterates on its own while using those tools, and it stops once it hits its iteration limit. A client recognizes this case by reading the response's `stop_reason` field, which holds the value `"pause_turn"`.